The bias mitigation criterion looks at whether Claude routes support tickets fairly across different customer demographics. It is checked through regular audits of routing decisions, which look for potential biases. The goal is consistent routing accuracy for all customer groups, with results staying within 2–3 percent of each other. An audit that finds a wider gap between groups shows that the benchmark has been missed.